`read:compliance_review_cases` and `write:compliance_review_cases` are never picked by hand on Claude Platform. When an organization admin creates a Console Admin API key, there are no scopes to select, and the key gets both automatically for use with the beta Safety Cases API. Timing is the condition: the key must be created while that API is available to the organization. A key made earlier never gains the access, and keys that belong to a test organization don't receive it.